**If I connect Fireflies to Claude, won't Claude be able to see every meeting in my company's Fireflies account?**

No. The Fireflies listing in the Claude marketplace states: "Claude works with your existing Fireflies permissions and only sees meetings you can already access." A meeting that is closed to you in Fireflies is also out of Claude's view through the connector, so your own access sets the boundary. A separate limit comes from your subscription, because some of the connector's tools depend on your Fireflies plan. What Claude can reach is set by your permissions, and some of the tools are tied to your plan.